The Claude Academy course "AI capabilities and limitations" has no prerequisites. It assumes neither a technical background nor any earlier experience with AI tools. The intended audience is anyone who uses generative AI in work or study, or is about to start, and wants to know why it behaves as it does. Educators, students, knowledge workers and team leads are all included, because the properties that the course describes don't change across use cases.